What does "used Claude today" mean for an engineer who never opens chat? A developer at a robotics startup needs a tooltip for the daily engagement number on an internal portal, and a firmware colleague insists that terminal work is being ignored.

The number comes from the Claude Enterprise Analytics API, which counts a user as active for a day when any one of these is true:

- The user sent at least one chat message in Claude.
- The user had at least one Claude Code session, local or remote, that was associated with the Claude Enterprise organization and included tool use or git activity.
- The user had at least one Cowork session with tool use or message activity.

The firmware engineer's sessions do count, provided they belong to the organization and include tool use or git activity. A Claude Code session with neither does not make someone active.